**What is GoodMem, and why would I add it to Claude?**

GoodMem is a plugin listed in the Claude plugin marketplace that provides memory infrastructure for AI agents. It lets an agent store information, retrieve it, and run semantic search over vector embeddings, which means searching by meaning through numeric representations of content. GoodMem comes with a Python SDK and a set of MCP tools. Together they manage three kinds of objects: embedders, spaces and memories. All three can be managed through natural language, so a user describes the operation and Claude carries it out. The plugin suits someone who wants an agent to keep documents and find them again by meaning.